**Knowing what to ask for, and not knowing**

Two portfolio managers share an office. One already knows she wants cheap mid-sized technology companies. The other just feels his book needs something new and has no filter in mind. Both wonder how much they must spell out to get stock ideas from Claude.

The `/screen` command in the equity-research plugin of Anthropic's repository anthropics/financial-services handles both cases. It takes screen criteria as its argument, and its argument hint is:

```
argument-hint: "[screen criteria, e.g. 'undervalued midcap tech']"
```

The first manager types `/screen undervalued midcap tech`, and the command tells Claude to use the criteria she provided. The second types `/screen` alone. With no criteria given, Claude is instructed to ask him what he is looking for: long/short, sector, style or theme. He can start without a prepared filter and answer that question when it comes.